A graduate student in statistics is skeptical whenever a company says its analytics are anonymous. Reading about how Anthropic studies product usage, she wants to know whether anyone checked that private details stay out of the results.

The system in question is Clio, which Anthropic uses for aggregated, privacy-preserving analysis. Anthropic has conducted extensive testing, auditing and benchmarking to validate that Clio's outputs contain no identifiable private information. That validation applies when Clio is used for research or for analyzing product usage in aggregate. It is not a claim about the separate safety-focused version of Clio, whose results can be linked to individual accounts and are restricted to a small number of authorized staff.

To examine the work herself, the student can read Anthropic's research paper on Clio, which gives detailed information on the system's architecture and its privacy evaluations.